The Debrief Guide is the fifth part of the interview guide recommended by the job-post-builder skill in Anthropic's small-business plugin. It is a short set of instructions for running the post-interview debrief. Each interviewer shares their scores before discussion begins, so there is no anchoring. Debrief time goes to the competencies where scores diverged. Any disqualifying signals are identified separately from the overall score.